Enterprise search in Claude, available on Team and Enterprise plans, answers questions by searching across all of a user's connected data sources. These can include SharePoint documents, Slack conversations, Gmail threads and Google Drive files. When a question such as "Summarize discussions about the Q4 product roadmap." is asked inside the organization's dedicated project, Claude synthesizes what it finds into a unified response with source citations.